# Decision guide: reaching Claude Code from a phone

Claude Code can be used from a phone through the Claude app for iOS and Android or through a messaging app. Match your situation to one of the cases below.

**You want to ask from a chat app while work stays on your computer.** Use Channels. This Claude Code feature lets you ask Claude something through Telegram, Discord, or iMessage, and the work runs on your own machine.

**The task needs your local filesystem, tools, or MCP servers.** Use Remote Control, which connects the Claude app to a Claude Code session on your computer. The machine has to be on, with Claude Code or the Desktop app running. From the app, you can pick among four permission modes: Manual, Accept edits, Plan, and Auto.

**Your computer will be off and the repository is on GitHub.** Start a cloud session from the app's Code tab. Cloud sessions have three permission modes in the app: Accept edits, Plan, and Auto.

**Someone else should start the session.** Send a link to `https://claude.ai/code/new` with query parameters added. It opens the app's new-session page with values already entered: `q` (or `prompt`) for the prompt, `repo` for the repository, `branch` for the branch, `mode` for the permission mode, and `model` for the model.

**You need Bypass permissions.** The app doesn't offer that mode for selection, whether the session is a cloud session or a Remote Control session.

**You depend on a local-only command.** Commands such as `/resume` don't work from the Claude app.